Chloe asked a weather Model Context Protocol (MCP) server for alerts about both tool and prompt changes. Days later no prompt alert has arrived, and she suspects a bug in her client.

The first message on her `subscriptions/listen` subscription can settle it. In SEP-2575 ("Make MCP Stateless"), a Final proposal created 2025-06-18, the server first sends `notifications/subscriptions/acknowledged`, a `SubscriptionsAcknowledgedNotification`, to confirm the subscription. Its `notifications` param includes only the types the server supports and agreed to honor. A server with no prompts omits `promptsListChanged`:

```json
{
  "jsonrpc": "2.0",
  "method": "notifications/subscriptions/acknowledged",
  "params": { "notifications": { "toolsListChanged": true } }
}
```

The example shows only the `notifications` param. Chloe should compare that set with what she requested. If `promptsListChanged` is missing, the server did not agree to send those alerts.

The current MCP specification is authoritative; SEP-2575 preserves the design as accepted.